Mei copied her working Go line for listing a telemetry destination's workspaces and renamed the method so that it would attach a new team's workspace. It compiled once she swapped the params type, yet she was still passing the destination's ID as the string argument.

That is the wrong ID. In the Anthropic Go SDK's beta service `client.Beta.Organization.TelemetryDestinations.Workspaces`, `List` takes `destinationID` as its positional string, while `Add` and `Remove` take `workspaceID`:

```go
var addParams anthropic.BetaOrganizationTelemetryDestinationWorkspaceAddParams
added, err := client.Beta.Organization.TelemetryDestinations.Workspaces.Add(ctx, workspaceID, addParams)

var removeParams anthropic.BetaOrganizationTelemetryDestinationWorkspaceRemoveParams
removed, err := client.Beta.Organization.TelemetryDestinations.Workspaces.Remove(ctx, workspaceID, removeParams)
```

Mei fills in each params value before the call. Both methods target /v1/organizations/telemetry_destinations/{destination_id}/workspaces/{workspace_id}, `Add` with POST and `Remove` with DELETE. `Add` returns `*anthropic.BetaTelemetryDestinationWorkspace`, and `Remove` returns `*anthropic.BetaDeletedTelemetryDestinationWorkspace`.